**Q: Only one of our workspaces will get EFS. Claude Code data sharing through the Development Partner Program continues in the others, doesn't it?**

It doesn't. Enabling Enterprise Frontier Safeguards (EFS) on a Claude Platform workspace turns off Anthropic Human Review, which is an Anthropic team's review of what safety monitoring finds. Turning off Human Review ends Claude Code data sharing in the Development Partner Program, and it does so for the entire organization. The effect isn't limited to the workspace where EFS was enabled, so a single EFS workspace is enough to stop that sharing everywhere in the organization. Tell whoever manages your participation in the program before you make the change.